A federation issuer that already exists in an Anthropic organization can be brought into Terraform using its ID. Replace `<federation_issuer_id>` below with the real value and give the address of the resource it should be imported into, here `example_federation_issuer`. The resource type that supports this import in the Anthropic Terraform provider is `anthropic_federation_issuer`.

```shell
terraform import anthropic_federation_issuer.example_federation_issuer '<federation_issuer_id>'
```